Pull request status for a Code session is read by Claude Desktop on third-party (3P) itself, and it covers pull requests, GitLab merge requests, and Gerrit changes. For a Gerrit change on a `googlesource.com` host, the app reads the status without a sign-in. It makes that read only if the egress allowlist `allowedEgressHosts` allows the change's review host, which has the form `<name>-review.googlesource.com`.